**Q: The same `ant` retrieve command gave me a browsable screen by hand and plain JSON inside a pipeline. Did something break between runs?**

Nothing broke. The Claude API's `ant` CLI picks the default for list and retrieve commands by checking where the output is headed. A terminal gets the interactive explorer, a fold-and-search view of the response. A pipe gets indented JSON.

Commands that create or modify resources follow a different default, `auto`, which prints indented JSON.

To choose the format yourself, name it with `--format`, which overrides both defaults:

```bash
ant models retrieve --model-id claude-opus-5-6 --format yaml
```

That command prints YAML, beginning with `type: model` and `id: claude-opus-5-6`, even when you run it directly in a terminal.